A QA tester at a home goods retailer notices that the staff assistant reasons before it answers and asks which setting governs that, since she plans to try several models. In Anthropic's commerce-agents repository, every call on `model` sends thinking in the mode given by `thinking_mode`, at the level given by the role config's `thinking_effort`. The merchant agent's analysis delegate, which runs on `analysis_model`, does the same. The default mode is `adaptive`, and every model from 4.6 on accepts it, so it suits her tests on models of that version or later. The other mode, `between_tools`, is accepted only by the models that document it, so she checks a model's documentation before switching to it.